A freelance developer building a booking tool for a yoga studio gets a failed reply from Zoom containing a status line, a number and a sentence. She wonders which of the three matters.

All three do, according to the troubleshooting checklist in the partner-built Zoom plugin from anthropics/knowledge-work-plugins, and each answers a different question. The HTTP status code indicates the error category: auth, validation or server. The error message provides specific details. The Zoom error code, the number in the body's `code` field, maps to a specific issue. A Zoom REST API error body looks like this:

```json
{
  "code": 300,
  "message": "Request Body should be a valid JSON object."
}
```

The checklist has her read the status first, the message second and the Zoom code third. Reading them together helps because the plugin's error table lists code 300 under both HTTP 400 (invalid request) and HTTP 404 (meeting not found).